Halfway through writing her own code to trim old messages from a long-running invoice agent, Dana wonders whether the library already handles it.

The Anthropic Python SDK (0.74.1 or later) does, through automatic context compaction, which replaces the conversation history with a summary once token usage passes a threshold. Dana adds one parameter, `compaction_control`, to the tool runner in the SDK's beta namespace and leaves the rest of the workflow unchanged. Here `MODEL`, `tools` and `messages` are her existing values:

```python
runner = client.beta.messages.tool_runner(
    model=MODEL,
    max_tokens=4096,
    tools=tools,
    messages=messages,
    compaction_control={"enabled": True},
)
```

Her model decides whether this is the right route. A Claude Cookbook tutorial from November 24, 2025 recommends server-side compaction for Opus 4.6, since it needs no SDK-level configuration. SDK-based compaction suits older models, or cases where a different, cheaper model should write the summaries.